Multiple deployments per day can replace monthly or quarterly releases once waterfall methodologies give way to CI/CD (continuous integration and continuous deployment) pipelines with automated testing. Those tests check performance, security and compliance requirements in addition to functionality. This account of faster releases and broader testing comes from Anthropic's Code Modernization Playbook, where the change in how teams work is called development practice evolution.